**Done with an app for good**

After moving to a city apartment, Hannah, an accountant, stopped hiking. AllTrails is still linked to Claude, and she has been switching it off chat by chat whenever her weekend plans come up. She wants a single step that ends Claude's access.

The step is to disconnect the app. AllTrails is a connected app, an outside app that Claude can access on her behalf and suggest when it fits. To remove it entirely, Hannah goes to Customize > Connectors, finds AllTrails, and disconnects it. Claude stops accessing the app immediately. The toggle she had been using, reached by clicking the "+" in the lower left of the chat and hovering over Connectors, applies only to the conversation where she flips it. A connected app can be disconnected at any time.